**I handle communications for a small nonprofit and we just finished our impact report with Claude. Most supporters won't open the full document. How can I get the highlights in front of them online?**

Ask Claude to turn the report's best numbers into social media content. In a follow-up message, it can pick out the 5-6 most compelling statistics and write a shareable post for each, with a short caption on why that metric matters. A prompt for this:

"Pull out our 5-6 most compelling statistics and create social media posts. For each metric, write a short caption that explains why it matters. Make them shareable—the kind of content that helps donors understand our impact quickly."

Verify critical metrics against your source records before posting.